Era Context is a plugin in the Claude marketplace, listed at claude.com/marketplace/plugins/era-context. Its purpose is personal finance, and its listing carries the tagline "Manage your personal finances using Claude." The page offers an "Add to Claude" link and names the tools that the plugin provides. Those tool names refer to subjects such as account balances, spending, cash flow, transactions and recurring charges.